**With the Qodo Standards plugin, is saying "load qodo rules" the sort of phrase meant to pull in our coding rules?**

Yes. In the Qodo Standards plugin from the Claude marketplace, that job belongs to the skill named `qodo-get-rules`. Its description says to use it on phrases such as "get rules", "load qodo rules" or "relevant standards". The skill retrieves the Qodo coding rules that are relevant to the work and applies them. Four kinds of work are named in its description: implementation, planning, refactoring and code review. A developer who is about to refactor a module, for instance, could say "get rules", which is one of the listed phrases, and refactoring is one of the listed activities.